While reviewing a colleague's change to their insurance-forms automation, Ravi spots two things. The settings cover only two of the desktop actions, and one entry is spelled `tripple_click`. He wonders which of these matters.

The settings object is `BetaComputerToolsetConfigs`, the per-member configuration for `computer_toolset_20260801` in the Claude API beta Messages reference, keyed by the names of the toolset's member tools. Leaving members out is fine: every member is an accepted key, each field is optional, and a member's defaults apply wherever its key is absent.

The misspelling is the real problem. Unknown keys are rejected, because the field set is this toolset version's complete member set. `tripple_click` names no member, so it is not ignored and does not fall back to defaults. Ravi asks for it to be corrected to `triple_click` and approves the short list otherwise.